**My understanding is that I can rename External Storage in the Claude API even while it's still pending configuration or already draining. Have I got that right?**

You have. External Storage is a bucket in the organization's own cloud account that has been registered with the Claude API, and its name can be changed in any status. The beta Organization endpoint for this is Update External Storage, a `POST` request to the storage's own path:

```
POST /v1/organizations/external_storage/{external_storage_id}
```

This endpoint can give the storage a new name, or it can clear the name. Both actions work whatever status the storage is in at the time of the call.